Scheduling meetings is the job of an assistant that reaches a calendar through an MCP server, whose access token is renewed during long chats. The developer assumed the connection details were remembered after the first call, as the system prompt is, and worries that a renewed token means starting over.

Both assumptions are wrong for message threads, the Claude API beta (header `message-threads-2026-08-12`) that keeps a conversation on the server between requests. The API doesn't store MCP server URLs, MCP authorization tokens, or the container `id`. Each request that uses them must include `mcp_servers` and `container` again.

A renewed token causes no trouble, because an MCP authorization token can change between requests of a thread. The rest of `mcp_servers`, and the `skills` in `container`, are fixed and must match the create request. A different value returns a 400 error with the code `thread_fingerprint_mismatch`.